`itemClass`, an argument of the `#[Constrained]` attribute, and a `@var` docblock both tell the Claude PHP SDK what an `array` property in a structured outputs model contains. For a class `MyModel` implementing `StructuredOutputModel`, either form works:

```php
#[Constrained(itemClass: MyModel::class)]
public array $first;

/** @var MyModel[] */
public array $second;
```

The SDK adds an `items` schema only when the element type is such a nested model. Scalar arrays (`string[]`, `int[]`) are emitted as an unconstrained `{"type":"array"}`.